Scanning his month-end spreadsheet, a brewery owner looks for what his head brewer earned and finds only sums. He also notices a short note about freelancers at the bottom of the wages tab.

Both follow the close packet format of the month-end-prep skill in Anthropic's small-business plugin. The workbook's Payroll sheet, present only when a payroll connector is connected, is kept to totals only. It has no employee names and no per-person amounts, and the format gives its reason: the run count and the month totals are what an accountant needs. The brewer's individual pay will therefore not appear there.

The note is a footnote required when Gusto supplied the contractor row, the row for contractor payments. It reads "Contractor payments cover US contractors only." The footnote tells him the scope of that row's figure.